**The config profile for Claude Desktop is deployed. Is there a special installer channel for MDM, and what will users see the first time they open the app?**

Use your organization's standard software-distribution mechanism to send the Claude Desktop installer to enrolled devices. When the app launches, it reads the managed configuration and detects the inference provider and credentials that you configured. The sign-in screen then gives users the option to start in Claude Desktop on 3P, the mode that runs on third-party inference from your organization's provider. For Macs where users have standard accounts, pick the `.pkg` of version 7.37095.0 or later so that updates need no administrator prompt.